**Advisor reasoning is never delivered**

The advisor in Claude Managed Agents (beta, `managed-agents-2026-04-01`) is a more capable model that an agent's primary thread consults during a turn. What a consultation delivers is the advisor's final text and nothing more. The advisor's own reasoning is never delivered. This holds under both policy outcomes: for advisor models whose output the developer may read, and for those whose output is redacted, meaning replaced in the developer's events by placeholder blocks.